A knowledge layer that scales AI-powered development is what Anthropic says results from sharing project documentation for Claude Code strategically across teams and organizations. That documentation covers a project's unexpected behaviors, how to set up the developer environment, and repository etiquette. Anthropic calls CLAUDE.md files, which are pulled into context when a new conversation starts, an ideal home for it. The claim appears in the guide "Scaling agentic coding across your organization," which locates the files' real power in the sharing.